Working with up to one million tokens of context in Claude Sonnet 4 became possible in beta in August 2025. Claude API and Amazon Bedrock users got the feature on August 12, while availability on Vertex AI came on August 26. That later date also brought higher rate limits for it with Claude Sonnet 4 on the Claude API. The feature is called the 1M token context window.